**Our open-source MCP server repo has self-hosted runners for everything. Okay to run the registry publish job there as well?**

Better not. On a public repository, avoid self-hosted runners for the GitHub Actions job that publishes to the MCP Registry, because pull requests from forks may be able to schedule jobs onto those machines. The warning holds no matter how well you've protected the token with Environment secrets, branch rules or reviewers. It matters because a registry token for an organization namespace can publish or overwrite any server under `io.github.<org>/*`. The example publishing workflows set `runs-on: ubuntu-latest` for the job. The MCP Registry is currently in preview.